`pushMessages()` and `setMessagesParams()` can cause an incomplete tool call to run when they are used to add the turn in a Claude SDK, and this holds in current releases. The call in question is a `tool_use` block with incomplete input, which can end a stream helper's final message. `generate_tool_call_response()` / `generateToolResponse()` runs it in current releases too. Older SDK tool runners (beta) can also execute such a call, which is a reason to update the SDK. Tools should run only when `stop_reason` is `tool_use`.